A logistics firm's data agent queries shipment tables through many tool calls per job. Management wants a quarterly target for how much input gets reused at the cheaper rate, and the developer has nothing to base it on.

The metric is cache-read share: the fraction of all input tokens read from the prompt cache, computed from each response's `usage` fields. Anthropic aggregated first-party Claude API usage (direct API only) for the 14 days ending August 23, 2026. It counted an organization's day as an agent loop when caching was used, prompts averaged 9 or more prior tool calls, and at least 10 such requests carried tool definitions and results.

The median share was 84.2% and the upper quartile 91.7%. The top decile read 94.2% to 94.8% for support, research, data and other agents, and 95.9% or more for coding. About 92% would be an upper-quartile goal.